**The `experimental-claude-tag-2026-10-21` beta header**

`experimental-claude-tag-2026-10-21` is the `anthropic-beta` value required by the Claude Tag API, the beta API that lets Claude Enterprise organizations manage Claude Tag in Slack. It is sent like this:

```
anthropic-beta: experimental-claude-tag-2026-10-21
```

If the header is left off, the API answers each request with `404`, just as though the endpoint did not exist. This applies to all Claude Tag API endpoints.